Subagent spawning on Claude Opus 4.8 tends to be less frequent by default, and prompting can steer it. Give the model explicit guidance on when subagents are desirable. The toy example below, written for a coding use case, covers both when to hold back and when to spawn several at once:

```text
Do not spawn a subagent for work you can complete directly in a single response (e.g. refactoring a function you can already see).

Spawn multiple subagents in the same turn when fanning out across items or reading multiple files.
```